A community radio station runs a call-in trivia hour, with Claude writing questions in an ongoing chat. Late in the show the producer needs shorter questions. The C# developer has been gluing notes like "[PRODUCER: ...]" onto the host's next message.

The Claude API accepts a system instruction in the middle of a conversation. In the Anthropic C# SDK it is a `SystemMessageParam`, added as its own entry in `Messages`. Its position matters: it comes right after a user message, and it is either the last entry or followed by an assistant turn. The top-level `System` value is left as it was.

```csharp
messages.Add(new UserMessageParam { Content = "Next question, please." });
messages.Add(new SystemMessageParam { Content = "From now on, keep questions under 15 words." });

var next = await client.Messages.Create(new MessageCreateParams
{
    Model = "claude-opus-5-6", MaxTokens = 1024, System = "You write trivia questions.", Messages = messages,
});
```

`messages` is the `List<MessageParam>` holding the chat so far. On the beta path the type is `BetaSystemMessageParam`.